**Q: My identity provider's dropdown offers ES384, PS256 and HS512. I figured the biggest number is safest. Which should I pick for Workload Identity Federation with the Claude API?**

Pick ES384 or PS256, because HS512 will be rejected. The letters decide acceptance here, and the number doesn't. Anthropic accepts only asymmetric signing algorithms from the RSA and ECDSA families when it verifies the JWT in a Workload Identity Federation exchange:

- RS256, RS384, RS512
- PS256, PS384, PS512
- ES256, ES384, ES512

The HMAC algorithms `HS256`, `HS384` and `HS512` are refused, and so is a token whose algorithm is `none`. If you'd like a 512 variant, RS512, PS512 and ES512 are all accepted.